A script that uploads many Plugin versions for a Claude Enterprise organization has to stay within 60 requests a minute, counted for the whole organization. Other calls that create, modify or delete things through the Claude Plugins API use up that same budget, so version uploads share it with them. This shared limit applies to Create Plugin Version (`POST /v1/organizations/plugins/{plugin_id}/versions`). Organizations on Claude Platform (Claude Console), or with HIPAA readiness on, cannot use the Plugins API at all.